For looking up production information, an AI assistant has tools named after the item being retrieved. Faults are covered by `get_fault`, `get_fault_comment` and `get_fault_counts`, and alarms by `get_alarm` and `get_alarm_history`. A check-in, a dashboard and a deploy correspond to `get_check_in`, `get_dashboard` and `get_deploy`. All eight are among the tools listed for Honeybadger, the Claude marketplace plugin that is Honeybadger's official MCP server.